**How a SMART on FHIR app finds a server's authorization settings**

Before requesting a token, an app has to learn where a FHIR server's `authorization_endpoint` and `token_endpoint` are. It can also check `token_endpoint_auth_methods_supported` (for example `client_secret_basic` or `private_key_jwt`), `scopes_supported`, and `capabilities` such as `launch-ehr`, `launch-standalone`, `client-public`, `client-confidential-symmetric`, `permission-v2` and `sso-openid-connect`. All five fields come back as JSON from one request to the discovery endpoint, which the fhir-developer skill in Anthropic's Claude for Healthcare plugin says every SMART on FHIR server MUST publish:

```
GET /.well-known/smart-configuration
```